**I assumed Gmail in Claude was a paid perk, and I'm on Free. Also, my coworker on our company's Team plan can't find it at all. What's going on?**

Paying isn't required. The Gmail connector is offered on every Claude plan: Free, Pro, Max, Ultra, Team, and Enterprise, so you can connect your Google account on Free.

Your coworker's problem probably comes from an organization setting. On Team and Enterprise plans, Gmail stays out of the connector list until an Owner or Primary Owner enables it for the organization. Your coworker should ask someone in one of those two roles to turn it on, and Gmail can then be connected.